**Q: Our self-hosted Claude Managed Agents deployment is really old, from before 0.13.0. Do I have to install each release on the way to 0.20.0?**

You can skip the releases in between and upgrade to 0.20.0 directly. A deployment that old does have one extra set of instructions, though: follow `CHANGELOG.md` in the 0.13.0 release archive.

That changelog adds to the rest of your work and doesn't replace it. The changes for later releases still apply, including those for anyone on 0.14.0 or earlier (such as the required encryption key, `CMA_STORE__CREDENTIALS_ENCRYPTION_KEY`) and on 0.15.0 or earlier (such as `cma-onprem` becoming `cma-server`).